`agent.id()` and `agent.version()` are accessors on the object that `client.beta().agents().create(...)` returns in the Java SDK. They identify a Claude Managed Agents (beta) agent, which is both reusable and versioned. A session refers back to the agent by placing the two values in a `BetaManagedAgentsAgentParams`:

```java
var agentRef = BetaManagedAgentsAgentParams.builder()
    .id(agent.id())
    .version(agent.version())
    .build();
```

The built reference is then passed to `.agent(...)` on the `SessionCreateParams` builder.